**403 from Claude Admin API project tags, and there's no `details` object in the error. IP allowlist?**

No, an allowlist rejection carries its own code. In the project tags beta (beta header `ce-project-tags-2026-10-09`), a request from outside your organization's IP allowlist returns `403` with `ip_not_in_allowed_range` in `error.details.error_code`.

A `403` with no error code means something else: the Admin API key lacks the scope that the request needs. A scope is a permission carried by the key, so check the scopes on the key you used and send the request with a key that has the one required.